Having built REST endpoints for a city's building-permit office for a decade, an engineer is asked to add a chat front end and assumes that she has an entirely new discipline to learn.

Most of her experience carries over, because tool use on the Claude API can be integrated like any other typed interface:

1. Define the schema for an operation, such as checking a permit's status.
2. Handle the callback, which arrives as a `tool_use` block with the tool name and JSON arguments.
3. Return a result in a `tool_result` block on the next request.

The caller is the part that changes. In her earlier systems, another program invoked a particular endpoint at a point fixed in code. Here a language model sits on the other side, and Claude chooses which function to call, and when, based on what the applicant has said in the conversation.